The optional `target-stack` argument of the `modernize-preflight` command, in the code-modernization plugin for Claude Code, triggers a practical proof: a version string is not enough. Claude is told to make a scratch directory outside `legacy/$system` (the system's code) with:

```
mktemp -d
```

There it creates the smallest project the stack allows, restores, builds, and runs one passing test with the stack's real package manager and test framework, then deletes the project. A target that cannot build in the environment is reported as a finding.